# Code review: listing session resources on Claude Platform on AWS

A teammate ported a shell script from the direct Claude API to Claude Platform on AWS. The script calls List Session Resources, the beta endpoint that returns a Managed Agents session's resources. This was the submitted version:

```bash
curl https://aws-external-anthropic.$AWS_REGION.api.aws/v1/sessions/$SESSION_ID/resources \
    -H 'anthropic-version: 2026-10-21' \
    -H 'anthropic-beta: managed-agents-2026-04-01' \
    -H "Authorization: Bearer $ANTHROPIC_API_KEY"
```

**URL: approved.** The host `aws-external-anthropic.$AWS_REGION.api.aws` is the right one for Claude Platform on AWS. `$SESSION_ID` fills `session_id`, the endpoint's only path parameter, a string that selects the session.

**Authentication: change requested.** The bearer API key is left over from the direct call. The documented AWS request authenticates with AWS SigV4 signing, which in curl takes three pieces: `--aws-sigv4` with the region and the service name `aws-external-anthropic`, `--user` with the access key ID and secret access key joined by a colon, and an `x-amz-security-token` header with the session token.

**Headers: change requested.** The endpoint accepts three optional headers: `anthropic-version` (a string), `anthropic-beta` (an array of AnthropicBeta values) and `anthropic-workspace-id` (a string). The submission has the first two. The documented AWS request sends all three, so please add the workspace ID to match it.

The revised version:

```bash
curl https://aws-external-anthropic.$AWS_REGION.api.aws/v1/sessions/$SESSION_ID/resources \
    -H 'anthropic-version: 2026-10-21' \
    -H 'anthropic-beta: managed-agents-2026-04-01' \
    --aws-sigv4 "aws:amz:$AWS_REGION:aws-external-anthropic" \
    --user "$AWS_ACCESS_KEY_ID:$AWS_SECRET_ACCESS_KEY" \
    -H "x-amz-security-token: $AWS_SESSION_TOKEN" \
    -H "anthropic-workspace-id: $ANTHROPIC_AWS_WORKSPACE_ID"
```

Note that `$AWS_REGION` now appears twice, once in the host name and once in the signing string.